With raw HTTP calls half sketched out, the developer of a catering company's quote builder pauses. The company gets Claude through Microsoft Foundry, the quote builder is PHP, and the developer assumed no ready-made library covered that pairing.

The Anthropic PHP SDK does cover it. Foundry is one of its supported platforms, with a dedicated class, `Anthropic\Foundry\Client`. The SDK works in applications on PHP 8.1.0 or higher and installs through Composer, here together with the recommended Guzzle HTTP client:

```bash
composer require "anthropic-ai/sdk" "guzzlehttp/guzzle:^7"
```

To obtain the client, call the static method `::withCredentials()` on `Anthropic\Foundry\Client`. Anthropic's Microsoft Foundry setup guide has detailed steps with code examples. The hand-written request layer for drafting menu quotes can be dropped in favor of this class.